An auto parts retailer's C# back office reports which helper checked each fitment table, and about half the rows have a blank where the identifier belongs. Those rows are correct. In Claude Managed Agents (beta), a workflow is a program the agent writes to run many other agents, each in its own session thread. An agent that the workflow defines itself is an inline agent: its thread's `Agent` field (`agent` outside C# and Go) has `type` `inline` and carries neither an `ID` nor a `Version`.

The report can print "inline" for those rows. If the retailer wants a helper it can trace, it lists that agent under `PredefinedAgents` in `Workflows`, inside the `Multiagent` block (`predefined_agents`, `workflows`, and `multiagent` in the API). A thread running such an agent shows its `ID` and `Version`, and the thread of a listed subagent shows them too.